**A sandbox was deleted mid-recovery and its storage stayed**

Timing explains the leftover. During a sandbox chart reinstall for self-hosted Claude Managed Agents, owner references are updated after the install, using step 6 of the `v1beta1` move, and any sandbox removed earlier than that doesn't take its volume along. Cleanup can't be undone, since deleting a volume destroys its files. Run `kubectl -n cma get sandboxes`, then `kubectl -n cma get pvc`, and match the names. The volumes to delete are those called `workspace-<sandbox-name>` with no listed sandbox.